**Where the time goes when evaluating a RAG pipeline**

Six seconds against an estimated 7 to 9 minutes: that was the gap between the two 100-question evaluations recorded for Level 2 (Summary Indexing) in Anthropic's Claude Cookbook guide on retrieval augmented generation, published July 2, 2024. The quick one checked retrieval alone at about 16 questions per second. The slow one generated each answer with Claude 3 Haiku and graded it with Claude 3.5 Sonnet, spending about 4.5 to 5.5 seconds per question. Rate limits can interrupt full runs, depending on usage tier, and anyone conserving tokens can consider skipping that slower step, the end-to-end evaluation.